Turning compared study results into a report for a regulatory submission takes one more message in the conversation. The order matters: the researcher reviews the comparison drawn from Benchling first, then asks for a Study Report generated from those results that can go into the submission. Claude handles this request as a follow-up prompt in its preclinical study analysis workflow.